An `advisor_tool_result` block carries an advisor model's guidance to the executor model in the beta advisor tool (Claude Messages API), and it has to travel back verbatim in subsequent requests. The rule is identical for plaintext `advisor_result` and encrypted `advisor_redacted_result` content. Your application does no decryption; the server handles that on the executor's behalf. A block like this one is returned exactly as received:

```json
{
  "type": "advisor_tool_result",
  "tool_use_id": "srvtoolu_abc123",
  "content": {
    "type": "advisor_redacted_result",
    "encrypted_content": "EqQBCkYIBRgCIiQ5ZjE0N2M2OC0yYWIxLTRkZTktYjA3ZC1hZTUyMzkxYjhkMmU..."
  }
}
```